An unauthenticated endpoint and a key-protected endpoint call for different additions to a Claude Tag Bundle. When Claude can call the service without any secret, as with a status API, add a host rule that permits the traffic, known as an allow domain entry. When the service expects a key or password, add a credential instead and skip the host rule, since requests matched by a credential don't require a domain entry. Note that the Claude Tag API is in beta and restricted to Claude Enterprise organizations.